**The `preferences` store and `proposals.md` in the daily-brief quickstart**

`preferences` is the memory store holding the user's rules in daily-brief, a Claude Managed Agents quickstart in anthropics/claude-quickstarts that posts a weekday brief to Slack. It is mounted read-only at the filesystem level, so the agent cannot edit those rules. The quickstart's README attaches a warning about a related file: when the user reviews `proposals.md`, it should be treated as untrusted text.